A museum's media technician has a narrated slideshow with a soundtrack, and he wants a Linux program to push it out to remote visitors in a video session. His question is which classes move outgoing media. The Zoom Video SDK for Linux has a group called senders, set out in the API reference of the Zoom plugin for Claude.

Three senders handle raw data, one per kind of media. `IZoomVideoSDKAudioSender` sends audio raw data, `IZoomVideoSDKVideoSender` sends video raw data, and `IZoomVideoSDKShareSender` sends share raw data. Sound that belongs to shared content has two classes of its own: `IZoomVideoSDKShareAudioSender` is the share audio sender, and `IZoomVideoSDKShareAudioSource` is the share audio source.

For the slideshow, the technician looks at `IZoomVideoSDKShareSender` for the slides and at the two share audio classes for the soundtrack.